When a member asks Claude a question while learning at academy.claude.com, the question is counted like a chat message against that member's ordinary Claude usage. Nothing extra is billed for the feature itself. If usage credits are turned on for the organization, its existing monthly spend limits apply. These are the cost terms of "Claude in Academy", the setting through which an organization allows the Claude-powered features of Claude Academy.